Priya maintains an internal dashboard and wants an AI assistant to use her team's tools. Her first sketch has three separate channels: one format for running a tool, a plain text file that lists what data is available, and a custom ping for status changes. She wonders whether she has to design and document all three herself.

The Model Context Protocol (MCP) already gives these jobs a common form. In MCP, all communication between clients and servers happens through JSON messages, and every message type has a specific purpose. One type calls a tool, another lists available resources, and others send notifications about system events. If Priya builds her integration as an MCP server, her three channels become different JSON message types within one protocol, exchanged between her server and the MCP client.